**Q: Which audit event do I filter on for skill sharing in Claude, and does it include the skill's files?**

Look for `role_assignment` events. When someone in your Claude organization shares a skill or plugin, the share is captured under that event type in both the audit log and the Compliance API. You can see who shared the item, who received it, and whether the share was peer-to-peer, to a group, or organization-wide. The organization-wide case applies to skills only. The files aren't included: the audit log records the share event itself and doesn't capture the contents of the shared skill or plugin.